**Keeping model strings and deprecation dates when switching to Google Cloud**

A team that already tracks Claude API model IDs and deprecation dates can keep both. An ID like `claude-haiku-5-5` is spelled identically, and the lifecycle schedule is the Claude API's own, on Claude Models on Google Cloud (Anthropic managed). Access is still tied to the Anthropic organization, though. If yours lacks access to the requested model, the response is a 404 whose error type is `not_found_error`.